Developers working through Microsoft Foundry (hosted on Anthropic), Claude Models on Google Cloud (Anthropic managed), Claude Platform on AWS, or the Claude API can have Claude write code that calls their tools from a code execution container. On every one of those four platforms the capability carries stable status. It is called programmatic tool calling, and it runs on code execution tool version `code_execution_20260120` or later.